After workshops, facilitators using a team-retrospective app photograph whiteboards covered in sticky notes, then retype every note so it can be summarized. The app's developer was about to add a separate text-recognition step ahead of Claude.

Vision on Claude Platform is the feature to try first: Claude can read and analyze images that are sent to it. The app can send the whiteboard photo and ask for the notes to be read and grouped by theme. All current models, including Claude Opus 5.6 and Claude Sonnet 5.6, support text and image input with text output, so the answer comes back as text.

As the app grows, other parts of the platform may be relevant. Its features and tools also include thinking, web search, file handling, streaming, computer use, fast mode and prompt caching.